# Change review: keeping a Claude apps gateway available through database failover

**Proposed change.** Move the Claude apps gateway's readiness probe from `GET /readyz` to `GET /healthz`, so that replicas keep receiving traffic while Postgres fails over.

**What the proposal gets right.** The gateway process can serve signed-in developers without the database. Bearer tokens are checked locally against the JWT secret, and session refreshes leave the store alone, so readiness handling in the orchestrator determines whether those developers keep working. The change would keep replicas passing during an outage.

**Concern 1: a broken replica still looks ready.** `/healthz` is the liveness endpoint and never reports not-ready. If one replica's Postgres connection does not recover, that replica passes the probe anyway. Leave the probe on `/readyz` and set `store.readiness_grace_seconds`, the readiness grace period, to more than the failover duration. A value such as `300` is an example.

**Concern 2: do not pad the value.** This deployment has spend limits on with the default fail-open behavior. Requests handled by a replica that stays ready go unmetered until Postgres recovers, so choose the lowest number that covers the failover.

**Concern 3: rollout order.** The key requires Claude Code v2.1.282 or later on the gateway server, and an earlier gateway that finds it refuses to start. Upgrade every replica, then add the setting.

**Concern 4: expectations.** Neither approach rescues new sign-ins. The device flow and its rate-limit counters are stored in Postgres, so developers who are not yet signed in must wait for recovery.

**Verdict.** Changes requested: keep `/readyz` and add the grace period after the upgrade.